The tags page at https://claude.ai/admin-settings/tags, found under **Organization settings** in claude.ai, is where an organization owner creates a tag key, the reporting category such as `cost_code`. A tag key must exist before the Admin API can be used to tag projects. The Claude Enterprise organization also needs access to project tags, which are a beta feature.